# Timeline of one join attempt by a Linux Zoom Meeting SDK bot

The C++ example in the Linux Meeting SDK bot guide, part of the partner-built Zoom plugin in anthropics/knowledge-work-plugins, handles each pass of its `joinMeetingWithRetry` loop in this order.

1. **Parameters are built.** `JoinParam.userType` is set to `SDK_UT_WITHOUT_LOGIN`. The `JoinParam4WithoutLogin` structure, reached through `joinParam.param.withoutloginuserJoin`, receives `meetingNumber`, `userName` and `psw`. The OBF ("on behalf of") token, which belongs to the Zoom user called the owner, is assigned to `app_privilege_token`.
2. **Media flags are chosen.** `isVideoOff` is true, as bots typically don't send video. `isAudioOff` is false, because transcription needs audio.
3. **The call is made.** `meetingService->Join(joinParam)` runs on an `IMeetingService`.
4. **The bot waits.** A return of `SDKERR_SUCCESS` does not establish that the bot is in the meeting. It takes a mutex and calls `wait_for` on a `std::condition_variable`, bounded by `join_timeout_ms`.
5. **The SDK reports the outcome** through this callback:

```cpp
void onMeetingStatusChanged(MeetingStatus status, int iResult) {
    std::lock_guard<std::mutex> lock(callbackMutex);

    if (status == MEETING_STATUS_INMEETING) {
        joinSuccessful = true;
        callbackCV.notify_one();
    } else if (status == MEETING_STATUS_FAILED) {
        if (iResult == MEETING_FAIL_OBF_OWNER_NOT_IN_MEETING) {
            ownerNotPresentError = true;
        }
        joinSuccessful = false;
        callbackCV.notify_one();
    }
}
```

6. **The loop decides what happens next.** A successful join returns true. If the owner was absent, or `Join()` itself failed with a retriable error, and attempts remain, the thread sleeps a fixed `join_retry_interval_ms` and tries again. The function returns false on a non-retriable error or after `join_retry_attempts` passes.